# Design Note: A Lookup Tool for Project Tag Keys

An internal admin tool stores the IDs of project tag keys, the tag keys that the organization defined in claude.ai, and needs to display the details of one key on demand. It will use the Claude API's Get Project Tag Key endpoint, `GET /v1/organizations/apps/project_tag_keys/{project_tag_key_id}`. This endpoint sits in the Admin API for project tags, a beta for eligible Claude Enterprise organizations. It takes an organization-level Admin API key scoped `read:project_tags` and the header `anthropic-beta: ce-project-tags-2026-10-09`.

**Input.** The tool passes one string as `project_tag_key_id`. Tag key IDs are prefixed `tkey_`, so the input form can flag a value without that prefix before making a call.

**Archived keys.** One code path is enough, because the endpoint returns a tag key in either state, archived or not. It follows that a 200 response alone doesn't show that a key is unarchived, and the tool shouldn't present it that way.

**Output.** The response is a `BetaProjectTagKey` object for one tag key. The detail view shows the fields found in the example 200 response: `id`, `key`, `type` (`"project_tag_key"`), the timestamps `created_at` and `archived_at`, and `allow_any_value` and `allow_on_chats_and_sessions`, both `true` in that example.

**Error handling.** The tool reads `error.details.error_code` from the response body and has a branch for each of the endpoint's own codes: `cmek_key_disabled`, which comes with HTTP status 400, and `sandbox_egress_restricted`, which comes with HTTP status 403. A fallback branch is also needed, since any method can return the general HTTP errors.